**`fill_form.py` in a PDF form Skill**

`fill_form.py` is a utility script in an example Agent Skill for PDF forms, and its job is to apply field values to a PDF. A utility script is a pre-made program bundled with the Skill. The Skill's instructions document it with the exact command Claude should run:

```bash
python scripts/fill_form.py input.pdf fields.json output.pdf
```

The script lives in the `scripts/` directory and is given three arguments in this order: `input.pdf`, `fields.json` and `output.pdf`.